**Does `effort` go inside the `thinking` dict? I can't work out where it belongs in the Python SDK.**

It goes in a separate argument, `output_config`. The `thinking` dict holds the thinking type and display option, while `output_config.effort` sets the effort level. A full adaptive-thinking request to Claude Opus 5.6 on the Claude API looks like this:

```python
import anthropic

client = anthropic.Anthropic()

response = client.messages.create(
    model="claude-opus-5-6",
    max_tokens=16000,
    thinking={"type": "adaptive", "display": "summarized"},
    output_config={"effort": "high"},
    messages=[{"role": "user", "content": "What is 27 * 453?"}]
)
```

Effort takes one of five values: `low`, `medium`, `high`, `xhigh` or `max`. The `"display": "summarized"` entry opts in to readable thinking text, which is empty by default on Claude Opus 5.6.